# Glossary of Agent Terms in the Genspark Case

These terms appear in Anthropic's customer story about Genspark, an AI workspace company, and its co-founder and CTO, Kay Zhu.

**ReAct-style agentic loop.** In this design a model decides each next step and is not bound to a fixed plan. Zhu had the idea in mind from 2023 and tested it on every new frontier model, roughly every three months, for two years. The models in those tests always failed in the same ways: they looped infinitely, hit one error again and again, or missed the point at which they had enough information to stop.

**Super Agent loop.** This is Genspark's working version of the idea, launched in early 2025. At each step Claude picks which of the 150+ tools to call next and judges when to gather more information, when to backtrack, and when to summarize and return a result.

**Fan-out.** Genspark sends its most demanding planning problems to multiple frontier models in parallel, and Claude reconciles the resulting plans into one.

**Lights-out factory.** Some Genspark engineers use this name for a setup that they built, in which issue creation, pull request composition, code review, merging and testing run automatically. The company's roughly 50 engineers produce 100% of its code through AI tools.

**Plan mode.** Zhu personally writes code in this mode of Claude Code, Anthropic's agentic coding tool. He compares it to talking with a very experienced software engineer who knows the codebase really well.

**Long-horizon agents.** These agents can run for hours or days instead of minutes. They are one of three directions that Zhu expects for model capability in 2026, along with effectively infinite context built through scaffolding around the model and orchestration models that drive fleets of sub-agents in parallel. Genspark had internal experiments running on all three.